**Case study: picking one model for software that runs on customers' clouds**

A vendor ships a Go and Java support assistant that customers connect to their own Claude access. Some use Amazon Bedrock and some use Microsoft Foundry. The vendor wants client-side fallback, the beta SDK middleware that retries a refused Messages API request on other listed models, to be supported for every customer.

**Candidate 1: Claude Opus 5.6.** On Bedrock, only the Amazon Bedrock (bedrock-runtime) option lists it, as is true of Claude Fable 5.2, Mythos 5.2, and Sonnet 5.6. The option named simply Amazon Bedrock has one exclusive model, Claude Mythos 5. The two share Claude Fable 5.1, Mythos 5.1, Fable 5, Opus 5.5, Opus 5, Sonnet 5.5, and Haiku 5.5. Rejected.

**Candidate 2: Claude Fable 5.1.** Both Bedrock options pass. Foundry hosted on Anthropic passes too, since it matches the Claude API's twelve models. Foundry hosted on Azure fails: it supports Claude Opus 5.5, Opus 5, Sonnet 5.6, Sonnet 5.5, and Haiku 5.5, with no Fable, Mythos, or Opus 5.6. Rejected.

**The survivors.** Claude Opus 5.5, Opus 5, Sonnet 5.5, and Haiku 5.5 are supported on every listed platform, Claude Platform on AWS included.

**The tiebreaker.** The assistant streams its replies. Claude Haiku 5.5 refusals come without a credit token, so the Java SDK never retries them in a stream (nor do TypeScript, C#, and Ruby), and the Go SDK retries only before any output (as do Python and PHP). The vendor drops Haiku 5.5, chooses Claude Sonnet 5.5, and still checks the stop reason on each stream.